**I've always called `logging/setLevel` to get logs from MCP servers. With a stateless server I see no log messages at all. Is the server broken?**

Probably not. SEP-2575, the Model Context Protocol proposal created 2025-06-18, replaced the `logging/setLevel` RPC with an optional field in each request's `_meta`, named `io.modelcontextprotocol/logLevel` and typed `LoggingLevel`.

Logging in that design is opt-in per request: your client asks for log messages by explicitly setting a level there. When the field is absent, the server MUST NOT send any log notifications for that request, so silence is the correct behavior. Set the field on each request whose logs you want. The proposal is a finalized historical record, and the current MCP specification has the authoritative requirements.